The Model Context Protocol (MCP) is an open source project, and it welcomes contributions from the community. Its work is spread across GitHub repositories. The specification repository, at github.com/modelcontextprotocol/modelcontextprotocol, holds the specification itself, the MCP docs and the Specification Enhancement Proposals (SEPs), which are the route for changing the protocol. SDKs and tools are kept apart from it: every one has a repository of its own inside the `modelcontextprotocol` organization. A person does not need a change ready in order to get involved.